**Worked example: counting a tool name against Claude Code's limits**

A developer connects an MCP (Model Context Protocol) server to Claude Code. The server's name is 30 characters long, and one tool has a 100-character name. Neither exceeds 128 alone, yet Claude never receives that tool.

The limit applies to the full name, `mcp__<server>__<tool>`:

| Part | Characters |
| :- | :- |
| `mcp__` | 5 |
| server name | 30 |
| `__` | 2 |
| tool name | 100 |
| Total | 137 |

The API accepts at most 128 characters, so Claude Code doesn't send this tool. It prints `Tool "mcp__<server>__<tool>" is not sent to Claude: its name has <N> characters and the API accepts at most 128`, and here `<N>` is 137. Because the fixed parts use 7 characters, the server and tool names together have 121 to share.

Two other request errors report name lengths, with different numbers:

- `tools.N.custom.name: String should have at most 128 characters`
- `tool_use.name: String should have at most 200 characters`

The figure 200 belongs to the `tool_use.name` field and does not raise the 128-character ceiling on the MCP tool's name.

Some tool-related request errors say nothing about length. `API Error: 400 duplicate tool_use ID in conversation history` and `API Error: 400 orphaned tool_result in conversation history` refer to the conversation history, and `API Error: 400 due to tool use concurrency issues` refers to concurrency. Counting characters is only relevant when the message gives a character limit.